**Q: Checking that I have this straight: in the regulatory-legal plugin, `gaps` is where I see flagged items that nobody has closed out yet, along with who's responsible?**

You have it straight. `/regulatory-legal:gaps` is the open gaps tracker in the regulatory-legal plugin of Anthropic's claude-for-legal repository. It lists what has been flagged and not yet closed across your portfolio, and it shows both an owner and a deadline. The command draws on the policy library captured in the cold-start interview, which asks who owns each policy so that gaps can be routed to the right person.